**I was going to give every participant a Record button in my Zoom Video SDK web app, since anyone can start a cloud recording. Right?**

No. Cloud recording in the Zoom Video SDK for Web is host only, according to the video-sdk/web skill in the partner-built Zoom plugin from Anthropic's knowledge-work-plugins repository. The host controls it through the recording client that `client.getRecordingClient()` returns, calling `startCloudRecording()` to begin and `stopCloudRecording()` to finish. To track what the recording is doing, listen for the `recording-change` event, which reports the status in `payload.state`:

```javascript
const recordingClient = client.getRecordingClient();

await recordingClient.startCloudRecording();
await recordingClient.stopCloudRecording();

client.on('recording-change', (payload) => {
  console.log('Recording status:', payload.state);
});
```